After a change to a project's Maven or Gradle configuration, a Java application that calls the Claude API might start throwing an exception at runtime. If the change replaced the default version of the JSON library, the Anthropic Java SDK may have detected an incompatible Jackson release. Staying on an old release carries a second risk, because bugs in earlier Jackson versions can reach the SDK and not all of them have workarounds. Upgrading Jackson is what users are expected to do about those bugs.